**Finding a Claude project that a colleague shared**

When a coworker on a Claude for Work plan (Team or Enterprise) shares a project, the recipient learns about it through an email notification. Locating that project later, along with any others that colleagues have opened to the same person, is a matter of checking one place in Claude where such projects are collected: the tab named "Shared with Me."